The network administrator at a regional newspaper has written strict outbound rules for the server where an archive-tagging agent runs its tools. She asks the developer whether anything the agent does escapes those rules.

Two things do. For a self-hosted sandbox on Claude Managed Agents (beta), your firewall stands in for the network limits that cloud environments provide, and it should enforce equivalent limits on the sandbox's traffic. It does not limit the MCP servers that the agent declares, so the developer must review those, along with any that the application sets for a session.

The web tools, `web_search` and `web_fetch`, are the other gap. They run on Anthropic's servers, outside the firewall's control, and are limited by their domain lists. The developer sets `allowed_domains` on each: only the needed sites on `web_fetch`, and the sites wanted in results on `web_search`.